# Closed calls and unfinished work

In Claude Managed Agents (beta, header `managed-agents-2026-04-01`), an MCP Task is a long tool call that an MCP server runs for a session with async tools. Two servers are involved. Anthropic's server tracks the call and checks its status, and the MCP server does the work. The call and the work can therefore end at different moments, and an error result describes only the call.

Sometimes Anthropic's server closes the call and also asks the MCP server to cancel. It does so when it ends the script that made the call, an interrupt being one example, and when the task asks for input, which a session has no way to give. In other cases it closes the call and sends no cancel request: the call has reached its time limit, the MCP server has rejected a status check, or status checks have kept failing. With or without the request, the work might still complete on the MCP server.

Other session features can end scripts too. At the cap of a session budget, a thread whose only running calls are MCP Tasks has those tasks cancelled and their scripts ended. The scripts' remaining open calls are closed, including ones that wait on the developer. On a workflow run's thread, which otherwise follows the rules for subagent threads, a stop other than the budget fails the thread, ends its scripts and closes its open calls, again including calls that wait on the developer.

Consider a task that imports product records. If its call closes with an error after repeated failed status checks, the import may still finish, and a second import could repeat the work. The state of the job on the MCP server's side is what settles whether a retry is needed.